**Timeline: the dates attached to Claude Mythos 5.2**

Several dates describe Claude Mythos 5.2, and each answers a different planning question.

**June 2026: what the model knows.** Two cutoffs fall in this month for Claude Mythos 5.2. One is the training data cutoff. The other is the reliable knowledge cutoff, which marks how far the model's knowledge is most extensive and reliable.

**October 2026: a comparison point.** This is the reliable knowledge cutoff of Claude Opus 5.6, four months later. A project that depends on recent knowledge should weigh it, because Claude Opus 5.6 matches Claude Mythos 5.2 on several specifications: a 1M-token context window, 128K maximum output, a Moderate latency rating and adaptive thinking (the model chooses how much to think) that is always on. It costs $4 input and $20 output per million tokens, half of the $8 and $40 charged for Claude Mythos 5.2.

**November 9, 2026: release.** Claude Mythos 5.2 was released on this day. Its status is "Active (verification required)".

**A date of your own: access.** Release did not open the model to everyone. An organization must be verified through one of Anthropic's verification programs, such as the Cyber Verification Program. To ask for access, it applies to the program covering its use case, so the application belongs in the project schedule ahead of any integration work.

**November 9, 2027: earliest retirement.** Claude Mythos 5.2 will be retired no sooner than this day, a year after release. The wording sets a lower bound and does not announce the retirement itself.